**Code review: a Claude Code `policyHelper` rollout**

The change adds a `policyHelper`, an executable that computes Claude Code managed settings at startup. The proposed `managed-settings.json`:

```json
{
  "policyHelper": "/usr/local/bin/claude-policy"
}
```

The helper's proposed stdout:

```json
{
  "permissions": { "deny": ["Read(//etc/secrets/**)"] }
}
```

The author also plans to have the helper emit `disableDesktopLocalSessions`.

**Comment 1: the value must be an object.** `policyHelper` takes `path`, `timeoutMs` and `refreshIntervalMs`. A bare path string is invalid, as is a `timeoutMs` below its minimum. Claude Code would report a dropped entry, skip the helper and start sessions on whatever managed settings remain. This version uses a 5-second timeout and a five-minute refresh:

```json
{
  "policyHelper": {
    "path": "/usr/local/bin/claude-policy",
    "timeoutMs": 5000,
    "refreshIntervalMs": 300000
  }
}
```

**Comment 2: the output lacks its envelope key.** Settings count only under `managedSettings`. As written, the deny rule never applies and Claude Code reports no error. Emit this instead:

```json
{
  "managedSettings": {
    "permissions": { "deny": ["Read(//etc/secrets/**)"] }
  }
}
```

**Comment 3: move the Desktop key out of the helper.** Claude Desktop reads the keys that only it uses, such as `disableDesktopLocalSessions` and `sshHostAllowlist`, without running the helper. A key that only the helper emits looks unset to Claude Desktop. Set it in the MDM policy or managed settings file that names the helper, which here is this same `managed-settings.json`.

**Comment 4: record the rollback.** To switch the helper off, delete the `policyHelper` key from the source that sets it.